**Keeping the cache after a user follows up with text**

After a round of tool calls with thinking enabled, a user types an ordinary follow-up message. For the Claude prompt cache to survive that non-tool-result turn, the model must keep its prior thinking blocks in context so the cached prefix is unchanged. This is the default on a defined set of models: every Claude Fable and Claude Mythos model, Claude Haiku 5.5, Sonnet models from Claude Sonnet 4.6 onward, and Opus models from Claude Opus 4.5 onward.